**Q: I assumed I could invoke zoom-meeting-sdk-macos myself, the way I'd type /debug-zoom in the Zoom plugin. Isn't it user-invocable?**

No. In the Zoom plugin from anthropics/knowledge-work-plugins, the frontmatter (the metadata block at the top of SKILL.md) marks `zoom-meeting-sdk-macos` as not user-invocable and lists trigger phrases:

```yaml
user-invocable: false
triggers:
  - "meeting sdk macos"
  - "zoom macos sdk"
  - "mac sdk meeting"
  - "mac custom ui"
  - "mac default ui"
  - "join meeting mac"
  - "start meeting mac"
```

Those seven phrases name the topics of the skill: the Zoom Meeting SDK on macOS, custom and default UI, and joining or starting a meeting on a Mac. The plugin's README lists `/debug-zoom` among its explicit slash workflows, along with others such as `/start` and `/build-zoom-meeting-app`.